**Link Work in the Ahrefs Skills - Automations.app Plugin**

Ahrefs Skills - Automations.app is a plugin listed in the Claude marketplace on claude.com. It supplies twelve read-only Agent Skills for Ahrefs SEO (search engine optimization) research, and three of them deal with links from three separate angles. Two terms help in telling them apart. A backlink is a link that points to a site from another site, and a referring domain is a site from which such links come.

The first angle is assessment of inbound links. The `ahrefs-backlink-audit` skill audits Ahrefs backlinks and referring domains against three concerns: their relevance, their recent changes, and the quality of the source.

Repair is the second angle. A broken backlink points to a URL that no longer works. The `ahrefs-broken-link-reclamation` skill takes Ahrefs broken backlink data and proposes a small list of fixes, each being a URL restoration or an equivalent redirect. Its output is a proposal, and the list is described as small.

The third angle turns inward, to links between pages of the same site. Here `ahrefs-internal-links` reviews the Link Opportunities in Ahrefs Site Audit. It applies two kinds of check: one for relevance and one for the canonical destination, meaning the preferred version of the URL that a link would lead to.

Relevance is named as a test in both the backlink audit and the internal link review. The three skills differ in the Ahrefs material that they start from: backlinks and referring domains, broken backlink data, and Site Audit Link Opportunities.